Better discussions about data than the teams had ever had before: that is how Kristy Crabtree described the effect of visualizations that staff could adjust and adapt over time. She also said that health professionals and other staff outside measurement roles found the high-quality visuals easier to engage with than pivot tables. Her remarks, made in a Q&A with Anthropic, concern the Claude-built dashboards from the International Rescue Committee's pilot in Burkina Faso.